Batched-document recall collapse is failure mode 1 in the catalog of Anthropic's clinical-note-extract skill (anthropics/healthcare on GitHub). It happens when several clinical notes are concatenated into one prompt. According to the catalog, recall on the later notes then drops sharply relative to processing each note alone. The miss is silent: no error appears, and findings are simply absent from the output. Rule 1 of the skill, one note per call, is the guard against it.